Appointment bookings at a veterinary clinic go through a tool whose inputs must match its schema exactly, so the developer marked it `strict: true`. Now she wants Claude to write one script that books follow-up visits for forty animals.

Programmatic tool calling on the Claude API fits the batch. Claude writes code in a code execution container, and that code calls her tools without a model round trip for each call. It requires the code execution tool at version `code_execution_20260120` or later and a supported model such as `claude-opus-5-6`.

The booking tool is not eligible as it stands. `strict: true` is the strict mode of structured outputs, and tools that set it are not supported with programmatic calling. She can remove `strict: true` and list `code_execution_20260120` in the tool's `allowed_callers`. Alternatively, she can keep strict mode and leave the tool direct-only by omitting `allowed_callers`.